**Q: How does srt know the Windows network fence is actually working before it runs my command?**

In the alpha Windows support of Anthropic Sandbox Runtime (srt), `initialize()` tests the fence in every session. It runs connects as the `srt-sandbox` account, both with its own token and under copies of that token whose integrity level has been lowered. Each lowered copy is tried twice: on a socket created before the token is assumed and on one created after. If any of these connects gets out, `initialize()` refuses to start.

The connects use the token a sandboxed command would get. When that token does not let a lowered copy be assumed, the attempt is reported as not made, as the `lowered-integrity-unprobed` residual, and is not counted as a failure.